**Parentheses inside `Tool(content)` rules in Claude Code**

`Tool(content)` is the form of a Claude Code permission rule that pairs a tool name with content, such as a path. Any parentheses inside the content are literal characters and need no escaping. This rule is therefore valid exactly as written:

```text
Edit(./Finance (2024)/**)
```

The rule as a whole must still end at its closing parenthesis. Inner parentheses like `(2024)` should be left unchanged when you repair a rule that Claude Code reported as malformed.